**Q: Baseline run finished. What gets written down, and how are later runs sized?**

Under Anthropic's single-agent-loop-kit skill, Claude records the baseline in `PLAN.md`: tasks complete, latency, tokens and model calls per task, the noise band, and the tokens the run used next to the estimate it gave. The noise band is how far the score moved between reps (repeated runs). From then on, every run is estimated from the baseline results instead of the probe, the earlier two-task trial:

```bash
estimate.py <flow dir> baseline --reps <r>
```

The `<flow dir>` is the folder that holds the eval's results. A baseline estimate covers every task, and the skill describes it as far closer than the probe's.